**Matching an XAF task to a skill**

Different jobs in a DevExpress eXpressApp Framework (XAF) project map to different Claude skills. Dynamic UI styling goes to `devexpress-xaf-appearance`, and `.xafml` files go to `devexpress-xaf-application-model`. CRUD (create, read, update, delete) logic is handled by `devexpress-xaf-business-logic`, with XPO-specific patterns in `devexpress-xaf-business-logic-xpo`. Class design belongs to `devexpress-xaf-business-model`, while UI logic and user interaction belong to `devexpress-xaf-controllers`. All six are among the skills listed for the Claude marketplace plugin Dx Xaf.